**`session.usage` precedes every idle transition**

`session.usage` is emitted by a Claude Managed Agents (beta) session immediately before the session goes idle, and the stop reason makes no difference. The event, a snapshot of cumulative usage and tracked list cost, is available in the events list as well as on the session stream. For a session that hits its budget, the consequence is a fixed order: `session.usage` comes directly ahead of the `session.status_idle` event whose `stop_reason` is `budget_reached`.